Charm Industrial's corporate customers also benefit from the company's faster carbon credit verification with Claude, according to Anthropic's case study. Major corporations that purchase carbon removal credits receive their verified credits more quickly, which allows them to meet sustainability commitments on schedule. The case study adds that improved data quality strengthens trust, and that this is critical because customers are paying for a removal product they will never physically see, although it can be tracked and measured.